A C# developer builds a warehouse inventory agent that thinks and calls tools. One streamed turn switched models midway, and the stored turn now holds the first model's reasoning and tool calls. He starts writing a cleanup function to run before replaying it.

`BetaRefusalFallbackHandler`, the C# version of the Claude SDKs' client-side refusal fallback middleware (beta), already does this, as do the Go and Java versions. The middleware retries refused requests on listed models and marks each handover with a `fallback` block. When it later sends a history turn containing such a block, it removes the `fallback` blocks and also these blocks that sit before the last one:

- thinking blocks
- `connector_text`
- every `tool_use`
- each `server_tool_use` that has no result

He can store the turn as received. The Python, TypeScript, Ruby and PHP middleware don't perform this full cleanup.